`design-space-explore`, the Claude for Manufacturing skill that generates many variants of an existing Autodesk Fusion model in one batch, names two metrics for itself. The first is configurations evaluated per program, and the second is design cycle time. For context, the skill's documentation says that modeling one design at a time by hand means evaluating three to five options and picking the best of that small set.